**How Carta Healthcare chose a model: four questions**

Carta Healthcare's Lighthouse platform performs clinical registry abstraction, which means finding the answers that clinical registries need inside medical records. Anthropic's case study of the company shows what guided its choice of Claude as Lighthouse's AI engine.

**Is patient data protected?** Security decided the selection, because Carta handles sensitive medical information, including protected health information. Claude's availability in Amazon Bedrock gave Carta confidence through data privacy protections and the assurance that customer data would not be used to train models.

**Does the model reason well enough?** Bedrock offered other options. Andrew Crowder, Carta's Vice President of Engineering and CISO, said: "While other models were available in Amazon Bedrock, no other model showed the capability for reasoning and understanding we found in Anthropic's models."

**Will hospitals approve it?** The case study calls clearing hospital IT and AI review boards a prerequisite for any system that handles patient data. Crowder credited published research on bias and model alignment with allowing Carta to pass rigorous hospital AI reviews.

**Does the approach hold up across hospitals?** Crowder said traditional data extraction and integration workflows in hospitals are brittle, vary widely between systems, and often break during electronic medical record upgrades. Carta wanted to be insulated from those inconsistencies and to deliver value without being tied to fragile, site-specific processes.

In the resulting system, whose pipeline used Claude Haiku 3.5 and Claude Sonnet 4 for extraction, Claude interprets structured and unstructured medical data semantically. It formulates answers, supplies justifications and surfaces direct citations from the record. The case study says the system can locate evidence that manual review easily misses, such as a document deep in a chart or one from an encounter years earlier.